**The journal file: what it deduplicates and when it resets**

The journal file, located at `JOURNAL_PATH` in Anthropic's Python orchestration mode example for the Claude API, stores subagent results keyed by a hash of each prompt. Its deduplication works across runs. It does not work within a single fan-out wave, meaning one batch of parallel subagents. An entry keeps being returned for the exact same prompt on every later run. Deleting the file is the way to start fresh and have those subtasks computed again.